**Q: We already designated support contacts on our Claude Enterprise plan. Isn't the internal help contact the same thing under a new name?**

They're separate settings with different jobs. Support contacts control who can reach Anthropic's human support team on Enterprise plans. The internal help contact is a person or team within your own organization, the one members contact about access, seats, and features your organization manages.

Use support contacts to decide who may talk to Anthropic's human support. Use the internal help contact to tell your members whom to ask in-house; it shows in Settings > Account in place of the Primary Owner's name and email. Availability differs as well: the internal help contact exists on both Team and Enterprise plans, where Primary Owners and Owners configure it.